`/meeting-sdk/ios/` is where the iOS platform docs for the Zoom Meeting SDK live, but a developer who follows the SDK package's `README.md` is sent to the generic Meeting SDK docs root instead. This mismatch is flagged as drift by the iOS versioning and compatibility reference in the Meeting SDK skill of the Zoom plugin, which is partner-built for Claude and published in the anthropics/knowledge-work-plugins repository.